**August 31, 2026: what the date decides**

August 31, 2026 separates accounts on Amazon Bedrock and on Claude Models on Google Cloud (Google managed). It concerns Claude Fable 5.1, Claude Opus 5.5, Claude Sonnet 5.5, and Claude Haiku 5.5, when resent thinking blocks fail the prefix check (content before them changed) and the beta setting `prefix_mismatch_behavior` is unset. AWS accounts and Google Cloud projects that first used any Claude model there on or after that date get the 400 error. Those whose first use came earlier can get either the 400 error or no error.